**I'm the Owner. Can I be my own Inference hooks test subject?**

*My plan was to create a custom "pilot" role, give it to myself, and watch my prompts hit our server before anyone else's do. Sound right?*

The pilot mechanism is right, but you won't be in it. Claude Enterprise Inference hooks send prompts and tool calls to your AI security server for a verdict. To try them on part of the organization, turn on **Limit by role**, set **Inspect** to **Only selected roles**, and pick the roles in the dialog box.

After that, a member is inspected only when set to **Custom roles** and assigned a selected role. Anyone set to **User**, **Owner**, **Primary owner** or any other role goes uninspected, even while holding your pilot role. Recruit a tester who is set to **Custom roles**.